"Let's connect it to my sandbox for now and move it later," suggests a developer at a wedding planning software company. The team serves Claude to planners through Amazon Bedrock and has reached the browser part of applying to offer customer-controlled storage for retained prompts and responses.

Moving it later isn't something the team can do on its own. In the Verification Portal, used when applying as an Enterprise Frontier Safeguards (EFS) platform, an AWS account linked to an Anthropic organization can't be unlinked by the company itself. The right organization is the one that will hold the platform's user profiles, which identify each end customer to Anthropic. The steps in the portal are:

1. Sign in to that organization.
2. Link the AWS account and apply to be a platform.
3. Accept the EFS terms for customer use.